A peak context of 333,977 tokens over 9 turns was the cost of starting a follow-up research task with no saved notes in the Claude Cookbook's memory demo (March 2026). Finding nothing in `/memories`, the directory used by the Claude API's `memory_20250818` tool, the agent spent three turns on searches and then read eight review documents in two batches of four. Half of them repeated the reading of an earlier session. The notebook logs this empty-memory version of Session 2 under the label `memory/s2-without`.